**Q: Any concrete ideas for a first real session with Claude's voice mode?**

Anthropic suggested four things to try when it updated voice mode in the Claude apps on July 23, 2026. You can practice for an important conversation and ask Claude for feedback on your communication style. You can talk through a client pitch and have Claude find gaps in your logic. Another option is to brainstorm ideas for your product roadmap and ask Claude to validate them with competitive research. Finally, you can ask Claude to help you evaluate a few different hypotheses for why your last video went viral.